No Candid account and no extra payment are needed to run basic searches of nonprofits and foundations from Claude, provided the person is on a paid Claude plan. Every paid plan includes free basic search through the Candid connector, a beta integration that gives Claude access to Candid's nonprofit and philanthropic data. Anyone who goes beyond basic search should know that certain advanced features may ask for additional authentication.